Priya runs product at a meal-kit startup and wants to show her cofounders a new sign-up flow. Her whiteboard photos don't convey how the screens connect, and her gray boxes look nothing like the company's green-and-cream branding.

The Claude artifact that fits is Claude Design. Claude offers several named kinds of artifacts for common work, and Claude Design is the one best for a design or a clickable prototype in a brand's colors and type. Her cofounders can click through the proposed flow and see it in the company's own look.

In a conversation with Claude, Priya can request it by name: "Use Claude Design to make a clickable prototype of our sign-up flow in our brand's colors and type." She could also describe the prototype without naming a kind, and Claude would pick what fits the task.